Multiplying token counts by standard rates can understate a Claude API bill, because some request parameters carry a premium that the counts don't reveal. A reviewer finds them by checking what each request sets and then consulting the Pricing page for rates. These parameters are price modifiers, and `speed` and `inference_geo` are two examples.